An official who handles digital projects for a Japanese municipal office wants a supplier that works with public bodies and that has tried the AI on its own staff.

NEC, a launch partner of Anthropic's reseller program for the Claude Partner Network, described itself in those terms. The company said: "Together with Anthropic, NEC is helping Japanese enterprises and public sector customers move AI into production with Claude."

NEC said it combines its systems integration and security expertise with lessons from using Claude company-wide as part of Client Zero. Client Zero is NEC's name for its practice of being its own first customer. The statement covers both of the official's criteria, public sector work and internal use, and it is NEC's own description. NEC Corporation was one of five launch partners in Japan.